`audit-xls`, a skill from the earnings-reviewer plugin in Anthropic's anthropics/financial-services repository, names five bugs specific to LBO (leveraged buyout) models, checked at model scope. They are debt paydown that doesn't match cash sweep mechanics, PIK (payment-in-kind) interest not accruing to principal, management rollover not reflected in returns, an exit multiple applied to the wrong EBITDA (LTM vs NTM, meaning last or next twelve months), and fees or expenses not deducted from Day 1 equity.